Live transcription messages reach a Zoom Video SDK application on Linux in two forms. Message text, `const zchar_t* ltMsg`, comes with a user and a `ZoomVideoSDKLiveTranscriptionOperationType` in `onLiveTranscriptionMsgReceived`. An `ILiveTranscriptionMessageInfo*` object comes in `onLiveTranscriptionMsgInfoReceived` and in `onOriginalLanguageMsgReceived`. Status is handled by `onLiveTranscriptionStatus`, and message errors by `onLiveTranscriptionMsgError`, whose two `ILiveTranscriptionLanguage*` arguments are the spoken and transcript languages. These five make up the live transcription group of the callback interface `IZoomVideoSDKDelegate` in the Zoom plugin's Linux API reference (anthropics/knowledge-work-plugins).

```cpp
virtual void onLiveTranscriptionMsgError(ILiveTranscriptionLanguage* spokenLanguage,
                                        ILiveTranscriptionLanguage* transcriptLanguage) = 0;
```